**Second tunnel client is broken. Force-remove it now and debug later? (Connect token switch, Claude Enterprise MCP tunnel, Docker Compose.)**

Debug first. Read the cause from the container's logs, and remove the container only afterwards:

```bash
docker logs "$NEW"
docker rm -f "$NEW"
```

`$NEW` holds the container ID of the second tunnel client, the one started to read the new connect token, so run both commands in the shell that you used for the switch. The old tunnel client keeps serving in the meantime. It reads the stored token if it restarts, though, so put the old token back in `data/connect-token` if you can't correct the cause immediately.